`mcp-generate-instructions` is a skill included in Axe Accessibility, the plugin from Deque in the Claude marketplace. It is meant for cases where the user asks to "generate accessibility instructions", "add axe instructions to my repo" or "bake a11y into my coding agent". In the last phrase, a11y is an abbreviation for accessibility.